An online bookstore runs a Ruby backend that was set up a long time ago and rarely has its dependencies updated. A developer wants to upload publisher catalogs to Claude with a header-free call copied from a newer project, and wonders whether the old backend is ready for it.

The thing to check is the installed version of the Anthropic Ruby SDK. The Claude Files API, which stores uploaded files for reference by ID, is out of beta and is reached through `client.files` with no beta header, but that form needs SDK 1.64.0 or later. If the bookstore's version is lower, the developer upgrades to at least 1.64.0 first and then writes:

```ruby
require "pathname"

file = client.files.upload(
  file: Anthropic::FilePart.new(Pathname("catalog.pdf"), content_type: "application/pdf")
)
```